Reading only the first match for a developer can undercount that person's Claude Code activity. Picture one entry with 5 local sessions and another with 2 remote sessions on the same date: the day's total is 7. The Claude Code Analytics API, an Admin API, produces such splits for API keys as well as for users, so the entries must be summed per actor. The cause is that a record covers a single combination of dimension values, and `is_remote` is one of those dimensions.